The Anthropic account team is who a platform asks when a customer with a direct agreement doesn't turn up in its Enterprise Frontier Safeguards (EFS) match. While Anthropic hasn't approved that customer, the platform serves them as a customer without EFS. A customer with a direct agreement who does turn up is in a simpler position: eligible, ready to be marked, and with no tasks to finish with Anthropic. The reference that separates the two cases is Anthropic's eligibility list.